**Where is the advice text in the response?**

*Beginner question: I added the advisor tool to a Claude API request with `claude-opus-4-8` as the advisor. Where do I look to see what it said?*

Find the `advisor_tool_result` block in the response and inspect its `content`. The advisor tool (beta) returns `content` of type `advisor_result` when the advisor model, the `model` named in the tool definition, produces plaintext. Opus 4.8 is such an advisor.

An `advisor_result` has two fields. `text` holds the readable advice, and `stop_reason` accompanies it; for instance, it is `"max_tokens"` when the advisor reaches the tool's optional `max_tokens` cap.

Confirm the `content` type before reading `text`. A failed consultation gives `advisor_tool_result_error`, and an encrypting advisor such as Claude Opus 5.6 gives `advisor_redacted_result`.